Structure & Identity is the first of the five decisions in a Claude Enterprise rollout. It includes choosing how many Claude organizations the company runs, one or more than one, where an organization is the boundary around members, groups, settings, and data. A company makes this call after confirming its prerequisites, and every other rollout decision sits inside the answer.